Admins on the Claude Team plan can purchase additional capacity for their team. Anthropic described this option on January 28, 2026 as the answer for power users who need more usage than their seats include. It sits on top of the usage built into the plan's standard seats and its premium seats, the latter of which include five times the usage of standard.